A bike-share operator meant to let Claude use its token only for `/v1/data`. The logs show the token also reaching `/v1/data-2`, a separate dataset.

In the Claude Tag API (beta, Claude Enterprise only), a Bundle credential's `path_prefixes` lists the paths that get the credential, and each entry is compared as plain leading text. So `/v1/data` matches any path beginning with those characters, `/v1/data-2` included. Adding a trailing slash changes the result: `/v1/data/` matches paths below it, though not the bare `/v1/data`. If the trip records sit under that folder, the slash version is what the operator wants.

Clearing the field widens access. An empty list matches all paths, and a JSON `null` is stored as an empty list. Prefixes are also no substitute for the service's own permissions, so the operator should restrict the token there as well.